The cold-start-interview skill of the regulatory-legal plugin, in Anthropic's claude-for-legal repository, asks about the user's practice setting before it builds the watchlist of regulators. It offers five answers: solo / small firm (no hierarchy), midsize / large firm, in-house, government / legal aid / clinic, and "My practice doesn't fit any of these." The choice shapes the gap-response process and the escalation entries. It is recorded in the practice profile, the config file that the interview writes, under `## Who's using this`.